Managed Agents separates the agent loop from tool execution. Anthropic always hosts the loop, but the tools can run in one of two places. The first is a cloud sandbox that Anthropic manages. The second is a self-hosted sandbox, which runs on your own infrastructure. Choosing the self-hosted sandbox moves tool execution to your side while the agent loop remains with Anthropic.